**Ids and idempotency keys under `/scaffold-commerce-agent`**

`/scaffold-commerce-agent`, the commerce-builder plugin command that scaffolds agents on the anthropics/commerce-agents packages, treats ids as opaque strings and passes them through unchanged. A commerce platform's global ids can therefore serve directly as product, listing, variant, and change ids, even though they may contain `/` or `:`. The command also covers writes that the platform deduplicates: such a write takes an idempotency key, derived from the session id and a hash of the cart lines.